Tomás has an Admin API key stored in his password manager and uses it in a setup script. When the script tries to add a machine identity for a reporting job through `POST /v1/organizations/service_accounts`, the call is not accepted, even though the key is current.

The kind of credential is the problem. Create Service Account in the Claude API does not accept Admin API keys. It requires an OAuth access token that carries the `org:admin` scope, and there are two ways to get one. Tomás can log in from the command line:

```bash
ant auth login --scope org:admin
```

The other way is a workload identity federation rule, which can also supply such a token. Once Tomás has it, he puts it in the `Authorization: Bearer` header of the request in place of his Admin API key.